Hours into an automated attempt on an inequality, a theoretical physicist wonders how anything stays organized when so many separate helpers each return an answer. Some answers will establish a lemma, some will kill an idea, and some will settle nothing.

In the siege skill of Anthropic's math-proof plugin for Claude Code, the judge handles this in every round. The judge is the subagent that writes the round's questions and assesses what the workers send back. It does three things each round: it reads the workers' answers, rewrites the running summary, and adds to a ledger of claims. Every claim in the ledger is marked PROVED, REFUTED or OPEN. The summary is rewritten round by round, while the ledger accumulates claims, including the one claim that serves as the run's goal.